**Code review: a plugin version report for one child organization**

The script below calls Get Plugin Version in the Claude Plugins API (Claude Enterprise organizations only; not Claude Platform (Claude Console) organizations or those with HIPAA readiness enabled). It prints part of each Plugin's newest version.

```bash
for PLUGIN_ID in $PLUGIN_IDS; do
  curl "https://api.anthropic.com/v1/organizations/plugins/$PLUGIN_ID/versions/latest?organization_id=$CHILD_ORG" \
      -H 'anthropic-version: 2026-10-21' \
      -H "Authorization: Bearer $ANTHROPIC_API_KEY" \
    | jq '{id, scan: .content_scan.status}'
done
```

**Key type.** Passing `organization_id` to read a child organization works with a `read:org_audit` or `read:compliance_org_data` key created for all of the parent's linked organizations. Please note that requirement in a comment, along with the accepted formats for `CHILD_ORG`: a UUID or an `org_`-prefixed ID.

**Error handling.** Nothing checks the HTTP status. A `CHILD_ORG` in neither format yields a 400. A 404 results when the organization is not a child of the key's parent or has no Plugins API availability. Report these separately.

**Pacing.** The loop is unthrottled. The limit is 300 requests per minute, applied to the organization the key was created in (the parent, for a key without its own organization), and every Plugins API `GET` and validation request shares it.

**Scan output.** Printing only `content_scan.status` drops two fields. The example response pairs status "completed" with `assessment` "warn" and `reason` "credential_exposure", so output all three.

**Missing context.** Consider adding `components`, an array of entries with `name`, `description` and `type` (such as "review-pr", type "skill"). `created_by` is also available; in the example response it has `type` "user_actor", a `user_id` and an `email_address`.